Maya runs operations for a small online bookshop, and her monitoring already lives in Better Stack. She uses Claude for much of her daily work and wonders whether there is a ready-made way to bring the two together.

The Claude marketplace lists a plugin called Better Stack, at https://claude.com/marketplace/plugins/better-stack. Its listing describes Better Stack as offering "Cloud hosting, observability, error tracking, real user monitoring, incident management, AI SRE and an MCP server." That description is the listing's own account of what the company provides. To get the plugin, Maya opens that page and selects the "Add to Claude" button, which opens in a new tab. The same page shows a "What's included" list of the skills that come with the plugin.